**Question:** I assumed a single `docker compose down` shuts off everything for a compromised Claude Enterprise MCP tunnel. A colleague says we could miss something. Who's right?

**Answer:** Your colleague. First confirm that an Owner has archived the tunnel, because stopping earlier could leave an attacker's tunnel client as the only one connected. Then, in the install's deployment directory, run:

```bash
docker compose down -t 0
```

Other projects from that same directory, which `docker compose ls -a` reveals, each need their own command:

```bash
docker compose -p <name> down -t 0
```

These commands cut open calls. If the saved log files haven't been copied to a safe system yet, copy them once the stack is down.